The deploy script for a property manager's maintenance-request agent ends with a smoke test: start a session, and if the call succeeds, declare the Asana connection healthy. The test passes even on the day someone stores a bad token.

That check can't catch the problem, because Claude Managed Agents does not block session creation over an invalid vault credential. A vault is the store of credentials that Anthropic manages for you, attached through `vault_ids`. When the credential for a declared MCP (Model Context Protocol) server is invalid, a request like this still creates the session successfully:

```json
{
  "agent": "agent_abc123",
  "environment_id": "env_abc123",
  "vault_ids": ["vlt_abc123"]
}
```

The failure arrives as a `session.error` event that describes the MCP auth failure. The smoke test should watch the session's events for `session.error` instead of relying on the create call alone.